On October 21, 2026 (2026-10-21), a package in Anthropic's C# SDK reached version 1.0.0. That package was Anthropic.Mcp, maintained in the anthropics/anthropic-sdk-csharp repository. For anyone matching dates to version numbers in the C# SDK, the pairing is 2026-10-21 with Anthropic.Mcp 1.0.0, a release that came with breaking changes as well as one listed feature.